**I figured the built-in toolset in Claude Managed Agents was all or nothing. Is there really no switch for single tools like web search?**

There is one. The agent toolset is a single entry in the `tools` array of the CreateAgent body, and it has two layers of settings. `default_config` carries the default permission policy, and `configs` lists settings for individual tools by `name`. Setting `"enabled": false` on a named tool turns it off:

```json
"tools": [
  {
    "type": "agent_toolset_20260401",
    "default_config": { "permission_policy": { "type": "auto" } },
    "configs": [
      { "name": "web_fetch", "enabled": false },
      { "name": "web_search", "enabled": false }
    ]
  }
]
```

This definition uses the `auto` policy as the default and disables both `web_fetch` and `web_search`. Managed Agents is in beta, so raw HTTP requests need `anthropic-beta: managed-agents-2026-04-01`. The SDKs send that header on agent calls automatically.